**Q: How does a diligence-issue-extraction run end? Do I just get a list of issues?**

The skill, in Anthropic's claude-for-legal corporate-legal plugin, closes with a next-steps decision tree, and the lawyer picks from it. There are five default branches: draft the X, escalate, get more facts, watch and wait, and something else. They are a starting point to be customized to what the run produced, not a lock-in. If the extraction surfaced more than about 10 issues, or whenever the user asks, the skill also offers a dashboard. That offer covers counts by severity, counts by house category, and a sortable grid of issues showing materiality, category and virtual data room (VDR) source.